Creating new documents, modifying or editing content, working with tracked changes, adding comments, "or any other document tasks": these are the triggers that one Claude skill lists for .docx files. The same description field claims document creation, editing and analysis, with support for tracked changes, comments, formatting preservation and text extraction. Two more fields sit beside it in the SKILL.md frontmatter (the file's header block):

```yaml
name: docx
license: Proprietary. LICENSE.txt has complete terms
```

This is the docx skill, which Anthropic's November 19, 2025 guide "How to create Skills" presents as a real-world example.